**Guardrails inside a speed-up message**

Students on a coding-bootcamp platform share modest lab machines with a Claude Opus 5.6 assistant. The developer wants faster builds but worries about a swamped computer or a student's notes deleted during cleanup.

Anthropic's slow-command reminder for Claude Opus 5.6 is a system message sent after a command exceeds 15 seconds, up to once per minute. Besides asking for parallel test runs, it ends with limits:

```text
Don't save time in a way that could overload the computer, damage the user's project, or make the results less reliable. Before deleting something you didn't create, look at what it contains, and ask first if it holds anything the user didn't mention. Still ask for authorization when you normally would, and keep working if the user asked you to.
```

Under this text, a folder the model didn't create gets inspected before removal, and unexpected contents prompt a question. Authorization habits stay as they were, and the model continues working when the student has asked it to.